**I bumped only the date suffix on my web search tool. Same calling behavior as before?** Went from `web_search_20250305` to `web_search_20260209`, no other edits. I've always understood that Claude calls the tool itself.

That held for your old version only. The `allowed_callers` field on a Claude API tool controls how the tool can be called, and its default depends on the web tool version. Earlier versions default to `["direct"]`, meaning Claude calls the tool itself. The `_20260209` versions default to the code execution caller only.

The field can permit direct calls (`"direct"`), calls from inside a code execution container (for example, `"code_execution_20260120"`), or both. Setting `"allowed_callers": ["direct"]` on the new version restores direct-only calls and turns dynamic filtering off.